**An unauthenticated admin page on the same port**

Before connecting a brewery's production-planning agent to its MCP tools, the MCP server's owner mentions that the same port also serves an admin page that trusts any request from the internal network. The operator hoped the `urls` setting for workload authorization grants (beta) would keep the self-hosted Claude Managed Agents server on the tools' path.

It won't. Anyone who can save an agent or start a session can make the server send MCP requests to any path on allowed hosts and ports, and `urls` doesn't limit those requests. Never allow a port where a service trusts requests from your network. Before allowing hosts, the authorization server's owner and the MCP server's owner must both confirm that no port needed for grants has such a service. If either can't, stop: the standard setup steps don't cover that case. The documentation in the release's archive describes other protections.